**Worked example: testing candidate Claude usernames**

Maya Chen has an Ultra plan, where Claude profiles and usernames are in beta. She wants a username, the unique public @name that also becomes part of her profile link. Because a username can't be changed once chosen, she checks her ideas against the format rules first. A Claude username runs from 2 to 30 characters, can include lowercase letters, numbers, and single hyphens, needs at least two letters, begins and ends with a letter or number, and has no more than six digits in a row.

| Candidate | Format result | Reason |
|---|---|---|
| `Maya_Chen` | Fails | Capital letters and underscores aren't among the allowed characters. |
| `maya--chen` | Fails | Hyphens have to be single. |
| `maya-` | Fails | The last character must be a letter or number. |
| `m7` | Fails | It has only one letter. |
| `maya1234567` | Fails | Seven digits in a row exceed the limit of six. |
| `maya123456` | Passes | Six consecutive digits are allowed. |
| `maya-chen` | Passes | It meets every format rule. |

With `maya-chen`, her profile link would be claude.ai/u/maya-chen, the page where she can share artifacts she has made.

Passing the format rules doesn't guarantee that she gets the name. It could be in use, previously used, reserved, too similar to an existing username, or against Anthropic's rules, and then she would need another choice. Claude might also ask her to verify it, since some usernames go through a quick check to reach the right person. In that case she follows the steps shown or contacts support. Since `maya-chen` is her own name, she can ask support to review her request if she can't get it, although Anthropic doesn't promise any username.